**We've run on-call for years and most days are calm. Can't I just schedule the On-Call Kit weather routine hourly to match the quiet gap?**

That would be a mistake if your gap for page-severity incidents is shorter than an hour. The On-Call Kit (anthropics/oncall-kit) says in `templates/routines.md` that the weather routine's schedule interval is the tightest cadence you ever want. A cadence guard inside the weather skill then decides whether each firing does anything.

The rule is never to set the schedule slower than the fastest target gap. With the template's placeholder gaps of 10 minutes during an open page-severity incident and 60 minutes when quiet, an hourly schedule is too slow, and a page-severity incident can't get its tight cadence.